**Q: I've done qualitative work for years and I'm wary of tool descriptions. What is the Listen Labs plugin for Claude actually pitched as, and who is saying it makes synthesis faster?**

That claim comes from the plugin's own listing in the Claude marketplace. The listing presents the plugin as a way to "Make Listen Labs a native part of your research workflow," and it calls the result "an AI-powered research assistant that helps you synthesize qualitative findings faster, with deeper insight." The pitch therefore has two parts. One is about fit, with Listen Labs built into the research workflow you run. The other is about benefit, namely quicker synthesis of qualitative findings and more depth. Read the speed and depth as the listing's description of the plugin.